Approving the wording of outreach emails is a different decision from approving their delivery, and neither covers the prospect list or the CRM record. Four decisions are kept apart in this way: list, copy, send and CRM write. Claude is told that a yes on one of them does not carry over to the rest of the chain. The rule comes from grow-pipeline, a skill in Anthropic's small-business plugin that builds sales pipeline for a business owner.